**Self-test: async tools across the three AWS offerings**

Async tools let an application tell Claude, on the Messages API, that a slow custom tool is still running, and then send the outcome in a later message. Amazon Bedrock, Amazon Bedrock (bedrock-runtime), and Claude Platform on AWS each support a different set of models.

**1. A service calls bedrock-runtime through Converse. Can it use async tools?**
No. On bedrock-runtime, InvokeModel is the only route that supports them.

**2. Suppose the service switches to InvokeModel but runs in AWS GovCloud.**
The answer remains no, because bedrock-runtime doesn't offer async tools there.

**3. Which thirteen models qualify on bedrock-runtime under those conditions?**
They are Claude Fable 5.2, 5.1, and 5; Claude Mythos 5.2 and 5.1; Claude Opus 5.6, 5.5, 5, and 4.8; Claude Sonnet 5.6, 5.5, and 5; and Claude Haiku 5.5. Claude Mythos 5 is absent.

**4. Name the ten models on Amazon Bedrock.**
The list holds Claude Fable 5.1 and 5; Claude Mythos 5.1 and 5; Claude Opus 5.5, 5, and 4.8; Claude Sonnet 5.5 and 5; and Claude Haiku 5.5. It lacks Claude Fable 5.2, Claude Mythos 5.2, Claude Opus 5.6, and Claude Sonnet 5.6.

**5. Which offering has no Claude Mythos model at all?**
Claude Platform on AWS has none. Its eleven models are Claude Fable 5.2, 5.1, and 5; Claude Opus 5.6, 5.5, 5, and 4.8; Claude Sonnet 5.6, 5.5, and 5; and Claude Haiku 5.5.

**6. Of the three, where does Claude Mythos 5 get async tools? And Claude Mythos 5.2?**
Claude Mythos 5 gets them on Amazon Bedrock alone. Claude Mythos 5.2 gets them only on bedrock-runtime, through InvokeModel and outside AWS GovCloud.